Just before a stand-up, a backend developer named Oleg asks the AI assistant in his team's Slack channel to recap yesterday's bug discussion. It answers:

> Couldn't verify your organization's settings right now. Please try again in a moment.

Oleg starts drafting a ticket that asks an admin to restore whatever got switched off, but this reply calls only for a retry. Claude Tag, which responds to mentions of Claude in Slack, sends it when it can't check the organization's scheduled tasks setting (which its replies call Routines) in the moment. The check couldn't complete, which is different from scheduled tasks being off. Oleg should wait a moment and mention Claude again. When the **Scheduled tasks** switch is off, the reply instead begins "Claude Tag is unavailable because Routines aren't enabled for your organization."